Sailors plan multi-day coastal trips with a chat assistant built on Claude Fable 5. When a fresh wind forecast arrives during a long planning session, the backend has to brief the model, and the developer wants the earlier turns to stay cached.

The Claude API handles this with a mid-conversation system message, which is an operator instruction appended to `messages[]` with `role: "system"`. Prompt caching matches on the prompt's prefix. Because this message sits after the history, the cached prefix stays intact.

```json
"messages": [
  ...history,
  {"role": "user", "content": "Is Thursday still good for the crossing?"},
  {"role": "system", "content": "Updated forecast: strong westerly wind on Thursday."}
]
```

Mode switches and dynamically injected state can be sent the same way. Claude Fable 5 needs no beta header for it, although support depends on the platform too, and Claude Sonnet 5 lacks the feature.